A surveyor's Ruby tool sends Claude Sonnet 5.6 two kinds of job: trivial unit conversions and knotty boundary descriptions. Its developer wants light reasoning for the first and deeper reasoning for the second, and has tried switching reasoning off and giving it a token allowance. Both attempts returned a 400.

On Claude Opus 5.6, Claude Sonnet 5.6 and Claude Opus 5.5, thinking is always on. `thinking: { type: "disabled" }` is rejected at every effort, and so is a thinking budget. The control for depth is `output_config.effort`, set on the request in the Anthropic Ruby SDK, with `thinking` omitted or sent as `{ type: "adaptive" }`.

Unset, effort is `medium` on these three models, whereas Claude Opus 5 defaults to `high`. To run the boundary jobs at `high` on Claude Sonnet 5.6, the developer must set `output_config.effort` explicitly.